**Q: So Zoom sends the same error code whether I've burst too fast or used up the whole day's quota, and only the message text differs in the body?**

Correct. The rate-limits reference in the Zoom Plugin, a partner-built Claude plugin in Anthropic's knowledge-work-plugins repository, shows code 429 for both errors. The per-second error is:

```json
{
  "code": 429,
  "message": "You have reached the maximum per-second rate limit for this API. Try again later."
}
```

The daily error is:

```json
{
  "code": 429,
  "message": "You have reached the maximum daily rate limit for this API. Refer to the response header for details on when you can make another request."
}
```

Because the `code` value is identical, it cannot tell you which limit was reached. The `message` does, and the daily one directs you to the response header for the retry time.